**Do memory paths change when I move from cloud to self-hosted?**

*Our agent's habits are built around `/mnt/memory/`. Must I fetch the store and pick a location myself?*

The paths are the same, and the worker does the fetching. When a self-hosted Claude Managed Agents worker (beta) claims a work item whose session has memory stores attached, it downloads each store to its `mount_path` (`mountPath` in Java and PHP, `MountPath` in C# and Go). That is the directory under `/mnt/memory/` that a cloud session would use. A store named "User Preferences" lands at `/mnt/memory/user-preferences/`.

The worker then opens those directories to the file tools the agent already uses in its working directory, and the session's system prompt describes the location to the agent.